Field notes from a survey crew come in Spanish, and the engineering office in Lisbon reads Portuguese. A developer pipes each note to Claude Haiku 5.5 with the single instruction "Summarize this," trusting the model to work out which language the summary belongs in.

Claude is able to detect the target language automatically, so the shortcut can work. Reliability improves, though, when the prompt explicitly states both the input language and the output language. Nothing in "Summarize this" says that the reader needs Portuguese.

The fix is one fuller instruction in the system prompt (the `system` parameter of the Messages API), the most reliable place for language instructions:

```text
The notes you receive are written in Spanish. Summarize each note in Portuguese.
```

Both sides are now named: Spanish going in and Portuguese coming out.